A game studio writes long lore compendiums with Claude overnight. After the team switched its job to Claude Opus 5.6, the batch was submitted with `max_tokens` at 300,000 and the `output-300k-2026-03-24` header. Nothing looked wrong that evening, but the request had failed by morning.

The cause is the model. That header turns on extended output, a Message Batches API beta that raises the output cap from 128,000 to 300,000 tokens. Claude Opus 5.6 and Claude Sonnet 5.6 are exceptions: on either one, asking for more than 128,000 output tokens fails whether or not the header is present. The error may stay hidden until the batch ends, so a quiet submission proves nothing.

The studio can keep `max_tokens` at or below 128,000 on Claude Opus 5.6, or send the longer requests to Claude Opus 5.5.